A solo consultant watched the last script of a verification run finish with exit code 1 and assumed the tool had crashed.

It had not. In the Code Modernization plugin, `/code-modernization:modernize-verify` builds its proof pack, the files that hold each module's verdict, with this command:

```
python3 "${CLAUDE_PLUGIN_ROOT}/scripts/proof_pack.py" $system $module
```

`$system` is the system's name and `$module` is the module; leaving `$module` off covers all of them. Claude runs it after writing `test-runs.json`. The script writes `analysis/$system/VERIFICATION.md` and `VERIFICATION.json`. Exit 1 only means "not PROVEN". The consultant's next move is to read the verdict and the reasons given for it, since a script computes the verdict from fixed rules that are written into the output.